**Choosing a Claude model for Text to SQL: accuracy against cost**

Picking a model for natural-language-to-SQL work means weighing pass rate against latency, tokens and cost, and the right balance depends on the use case. One recorded comparison found that the more consistent model, Claude 3.5 Sonnet, was also slower, costlier and heavier on tokens than Claude 3 Haiku. Those are older models, and the numbers are fixed values that don't describe current ones, so the evaluation must be re-run before deciding. The comparison appears in the Claude Cookbook guide "Text to SQL with Claude" (September 23, 2024) and was produced with the open source Promptfoo evaluation toolkit.